**Q: I thought sandboxed commands in Claude Code never prompt for approval. Our managed policy has sandboxing on and developers still get asked. Why?**

Look at `sandbox.autoAllowBashIfSandboxed` in your policy. When it is `false`, sandboxed commands follow your permission rules and the permission mode, so being sandboxed doesn't approve a command by itself.

Setting the key to `true` turns on auto-allow, which approves most sandboxed Bash commands without a prompt:

```json
{
  "sandbox": {
    "enabled": true,
    "autoAllowBashIfSandboxed": true
  }
}
```

Auto-allow covers most sandboxed Bash commands, not all of them. Keep the key at `false` if you want permission rules and the permission mode to decide how sandboxed commands are handled.